Ingrid supports a simulation team. Saved conversations on two of its Linux servers can't be continued, and she needs to tell slowness from bad output.

Claude Desktop's `main.log`, in the device's logs directory, separates them. For a Linux or macOS SSH host, the newest line containing `[SSH] Whether conversations on <host> may be resumed here:` ends in a result word. Before 18.19841.0, look for `[SSH] Whether Claude Code on <host> goes to Amazon Bedrock and is held to it:`.

`timed_out` and `silence` mean that the host, or the launcher that starts Claude Code there, took too long to answer. `run_failed`, `not_json` and `too_much` mean that this command exited with an error or printed something other than its answer:

```bash
claude auth status --json
```